Approval prompts raised by a project's threads go to the user and to nobody else in Claude Desktop on third-party (3P). These threads are the tasks that Claude opens from a project chat, one per piece of work. Each new thread begins with whatever permission mode its project chat is using, with a single exception: no thread begins in the mode called **Skip all approvals**.